**True or false: a self-test on the Claude Admin API with the Python SDK**

In every statement, `client` is `anthropic.Anthropic()` and the organization is a Claude Console organization.

**1. A `for` loop over `client.organization.invites.list(limit=10)` stops after 10 invites.**
False. The loop fetches further pages automatically, and `limit` decides only how many items a page holds. The list calls for members, workspace members and API keys behave the same way.

**2. That list contains only invites still awaiting a reply.**
False. Accepted and expired invites are returned next to pending ones. Read each invite's `status`, which comes with its `id` and `email`.

**3. An invite is deleted by its ID.**
True. Pass the `invite_...` value to `client.organization.invites.delete`.

**4. An API key with `"principal": null` and `"expires_at": null` is a workspace key with no expiration.**
True. The `principal` field names the identity that a key acts as, and it is `null` for a workspace key. A `null` in `expires_at` marks a key without an expiration. Both fields, along with `scope`, come with every key.

**5. A principal of type `user_actor` marks a service account key.**
False. `user_actor` comes with a `user_id` (`user_...`) and marks a personal key. A service account key shows `service_account_actor` and a `service_account_id` (`svac_...`).

**6. All four methods under `client.organization.workspaces.members` take the workspace ID first.**
False. Two do: `add("wrkspc_...", user_id="user_...", workspace_role="workspace_developer")` and `list("wrkspc_...", limit=10)`. The other two begin with the user: `update("user_...", workspace_id="wrkspc_...", workspace_role="workspace_admin")` and `remove("user_...", workspace_id="wrkspc_...")`.

**7. Adding, updating or removing a workspace member calls for an access token.**
True. Set `ANTHROPIC_AUTH_TOKEN` and leave `ANTHROPIC_API_KEY` unset.